**Q: I keep our company's numbers in Metabase. Is there any way to get Claude to look things up in there for me?**

Yes. Metabase has a listing in the Claude Marketplace at claude.com/marketplace/plugins/metabase, where it is described as "Query and explore your Metabase data". According to that listing, you can use it to search tables and metrics, explore the values held in fields, and construct or run queries against your data. In practice that covers finding the right table or metric, checking what values a field contains, and then building a query or running one. The listing page has an "Add to Claude" link.